**Looking up the rate limits for a model or a workspace**

To find out which rate limits an Anthropic organization has for `claude-opus-5-6`, filter the Claude Admin API's rate limit report by model. In the Python SDK (releases since August 26, 2026):

```python
client.beta.organization.rate_limits.list(model="claude-opus-5-6")
```

The `model` filter is optional, and so is a second one, `group_type`. When the question concerns a single workspace, pass its ID to the workspace-level report:

```python
client.beta.organization.workspaces.rate_limits.list("wrkspc_...")
```

Results from `rate_limits` and from `workspaces.rate_limits` are paginated.